A retry loop is a weak remedy for Claude API attempts that ran out of output room. Sending the task again under the same limit mostly produces another failure, and sending it under a larger limit means paying for the truncated try as well as the replacement. Either way, the retry seldom pays off. The limit involved is `max_tokens`, the parameter that caps the length of a single response.